Typing `/fast` in a session on a third-party (3P) Claude Desktop deployment returns a notice that fast mode is not available. The notice is expected: in these deployments, the app launches Claude Code for Cowork and Code sessions with fast mode switched off. Claude Desktop made this change in v2.9939.2 on 2026-09-24.